# Three places where tool runner streaming is switched on

The tool runner, a beta helper in the Claude SDKs, runs your tools whenever Claude calls them and manages the request and response cycle. Six SDKs can stream from it, and they expose the switch in three different places.

**A request parameter.** Python passes `stream=True` to `client.beta.messages.tool_runner(...)`, and TypeScript passes `stream: true` to `client.beta.messages.toolRunner({...})`. In both languages the runner then yields `BetaMessageStream` objects. The accumulated message for a turn comes from `get_final_message()` in Python and from `await messageStream.finalMessage()` in TypeScript.

**A method on the runner.** C#, Java and Ruby build the runner first and ask it for streams afterward:

- C# creates it with `client.Beta.Messages.ToolRunner(new MessageCreateParams {...}, [tools])`. Calling `runner.Streaming()` returns a nested async sequence with one inner stream for each API call, and both levels are read with `await foreach`.
- Java calls `runner.streaming()` on a `BetaToolRunner` and receives a `StreamResponse<BetaRawMessageStreamEvent>` per turn. Each of those responses must be closed after use.
- Ruby creates it with `client.beta.messages.tool_runner(...)` and calls `runner.each_streaming` with a block, which receives a stream to walk with `stream.each`.

**A separate constructor.** Go makes the choice when the runner is created. `client.Beta.Messages.NewToolRunnerStreaming` takes the tools and an `anthropic.BetaToolRunnerParams` value, and `runner.AllStreaming(ctx)` drives it. Every pass of `for events, err := range runner.AllStreaming(ctx)` supplies the events of one API call, and the nested `for event, err := range events` loop reports its own error as well.

| SDK | Switch | Kind |
| --- | --- | --- |
| Python | `stream=True` | Parameter |
| TypeScript | `stream: true` | Parameter |
| C# | `runner.Streaming()` | Method |
| Java | `runner.streaming()` | Method |
| Ruby | `runner.each_streaming` | Method |
| Go | `NewToolRunnerStreaming` with `AllStreaming(ctx)` | Constructor |